Nadia teaches evening programming classes and wants an AI assistant next to her lesson files, but her laptop runs an editor install she hasn't updated in a long while. Before she spends time on setup, she wants to know what she needs.

The Claude Code extension for VS Code, which adds a chat panel beside the files, has two prerequisites. The first is VS Code 1.94.0 or later, so Nadia should check her version and update if it is older. The second is an account: a Claude plan that includes Claude Code, or a Claude Console account if she pays for API usage. Either kind of account meets the requirement. People whose organization provides Claude through Amazon Bedrock, Google Cloud, Microsoft Foundry, or its own gateway follow a separate sign-in setup.